An operations analyst at a logistics firm has a written design for a shipment-approval workflow and wants it turned into a working automation without assembling each piece by hand. Her company uses Automation Anywhere.

Automation Anywhere Code, a plugin listed in the Claude marketplace, is made for this job. Its listing says it can build, run, test and maintain Automation Anywhere solutions. It takes either of two kinds of input: a plain-language request or a design document, which can be a PDD (Process Design Document) or an SDD.

The plugin works directly in the user's Control Room through the Control Room API. The analyst adds it from its marketplace page with "Add to Claude", completes the guided onboarding that connects it to her Control Room tenant, and then supplies her design document or describes the workflow in ordinary sentences.